Writes go through but lists don't. At a coffee roaster, a script first looks up what is configured for Claude in the wholesale team's Slack and then updates it. The developer asked for write permission alone, expecting it to include reading.

In the Claude Tag API, a beta for Claude Enterprise organizations only, an Enterprise Admin API key carries one or both of two independent scopes:

| Scope | Endpoints covered |
| --- | --- |
| `read:claude_tag` | all `GET` |
| `write:claude_tag` | all `POST` and `DELETE` |

Write doesn't grant reads, and no other scope gives access, so a look-up-then-update script needs a key holding both.

One detail may have hidden the gap during testing. The response to a change contains the changed resource even when the key has only `write:claude_tag`, so the script saw data come back from its updates without being able to call any `GET` endpoint.